**Q: What has to happen, in order, before I can call the Safety Cases API on Claude Platform on AWS? Is having AWS credentials enough?**

Credentials alone aren't enough, because the Compliance API has to be turned on first.

1. Someone turns on the Compliance API in the Claude Console. That takes two things together: the Admin role and the `UpdateComplianceSettings` IAM action.
2. Once it's on, you can use the Safety Cases API with AWS credentials. You can also read the Compliance API's Activity Feed the same way.

The Safety Cases API is in beta. If the person doing step one has the role but lacks the IAM action, or the reverse, get the missing piece granted before enabling the Compliance API on Claude Platform on AWS.